Two colleagues at an insurance company ask for help with Claude on the same afternoon. Dele, on the service desk, reaches a person at Anthropic. Mei, in claims, gets an AI response, and she asks why they were treated differently.

Their company is on the Claude Enterprise plan with the Support contacts setting turned on. In that state, members of the groups the organization has designated can reach Anthropic's human support team. Dele belongs to such a group. Everyone else, Mei included, gets AI support, which handles most questions instantly. Admins and Owners can also be given human support through the Always include Admins and Owners checkbox. If Mei's work calls for human support, a Primary Owner or Owner decides which groups are designated, so she should raise it with one of them.